**Q: On the Anthropic-managed Google Cloud option, where do my project and workspace go when I retrieve a memory store, and what do I authenticate with?**

Both IDs go in the URL path, and the bearer token is an access token printed by gcloud. For Google Cloud (Anthropic managed), the beta Retrieve a Memory Store request looks like this:

```bash
curl https://claude.googleapis.com/v1/projects/$ANTHROPIC_GOOGLE_CLOUD_PROJECT/locations/global/workspaces/$ANTHROPIC_GOOGLE_CLOUD_WORKSPACE_ID/invoke/v1/memory_stores/$MEMORY_STORE_ID \
    -H 'anthropic-version: 2026-10-21' \
    -H 'anthropic-beta: agent-memory-2026-07-22' \
    -H "Authorization: Bearer $(gcloud auth application-default print-access-token)"
```

The host is `claude.googleapis.com`. The project follows `projects/`, the location is `global`, and the workspace follows `workspaces/`. After `invoke` comes the endpoint's usual path, `/v1/memory_stores/$MEMORY_STORE_ID`, ending in the `memstore_...` ID of the Claude Managed Agents memory store, a workspace-scoped container for agent memories. The token comes from `gcloud auth application-default print-access-token`.